Offered several ways to go deeper at the end of a review, a portfolio specialist picks only two and asks where the results will land. The portfolio-rebalance-review skill in Anthropic's Claude for Financial Advisors plugin tells Claude to name each follow-up plainly and run only what the advisor accepts. Each accepted item has a set place in the markdown file. A further read, such as concentration and flagged issues, is folded into the Further reads section and framed as the analytics platform's own finding. An alternative approach, such as contributions only, goes beside the plan it is an alternative to. The comparison of current against proposed folds in where Step 4b says, which is the drift analysis's Before / After section, alongside the allocation comparison already there.